For a second message to land in the same conversation as the first, a hosted Claude Agent SDK agent needs the session ID that the SDK generated. That ID becomes known on the opening turn, where it can be read from the `ResultMessage`. The FastAPI server in the Python-based Claude Cookbook recipe "Hosting your agent" captures it there and keeps it. On each later request for that conversation, the saved ID is supplied to the SDK through `resume=`.